`SmartSummaryManager` is the class that forms the complete Smart Summary example for the Zoom Meeting SDK for Windows in the partner-built Zoom plugin of Anthropic's knowledge-work-plugins repository. Smart Summary is the AI-generated meeting summary. The class's `Initialize(IMeetingService*)` gets the AI Companion controller and then the summary helper, returning false if either is null. It then registers `m_handler`, whose class implements `IMeetingAICompanionSmartSummaryHelperEvent`, with `SetEvent`.

```cpp
bool Initialize(IMeetingService* meetingService) {
    m_aiCtrl = meetingService->GetMeetingAICompanionController();
    if (!m_aiCtrl) return false;
    
    m_summaryHelper = m_aiCtrl->GetMeetingAICompanionSmartSummaryHelper();
    if (!m_summaryHelper) return false;
    
    m_handler.m_manager = this;
    m_summaryHelper->SetEvent(&m_handler);
    return true;
}
```